Before leaving her desk, Noor typed `/remote-control checkout-fix`, meaning to give the session a recognizable name. Claude answered as if "checkout-fix" were a request.

Claude Code 2.1.347 (December 14, 2026) changed what text after that command does. `/remote-control <message>` now turns the Remote Control feature on and sends the message to Claude. Naming a session is the job of `/rename`, so Noor should run that command for her label. The new form lets her enable Remote Control and hand over work in one line:

```
/remote-control run the checkout tests and fix any failures
```

The same release also gave her a direct way to stop. When she is back at her desk and no longer wants Remote Control, this turns it off:

```
/remote-control off
```